Choosing whom to approach at a named company is narrowed to the best 1–5 contacts by one skill of the Leadfeeder plugin for Claude. Buyer Persona fit and visit identification determine the ranking, and the result comes with a buying-committee coverage read that shows which departments are covered. This skill is `find-my-buyer`, listed under the name Find My Buyer.